A status page for a ferry operator's internal tools turns a "Claude credential" light red whenever any call comes back with a bare `Not found`. The light goes red when a transparency log check is added, although the same key works for other Compliance API requests.

The light is drawing too strong a conclusion. A bare 404 `Not found` (type `not_found_error`) from the Claude Compliance API often means that the request did not authenticate or that the path does not exist. The transparency log endpoints add another possibility: with a valid key, the response can mean that there is no log this key can read.

The developer can still confirm that the key is sent in `x-api-key` and starts with `sk-ant-api01-` or `sk-ant-admin01-`. If so, the page should list "no readable log" as a possible cause rather than declaring the key bad.